For a video-editing copilot, the timeline tool has a very long description, and it joins the chat only once a project's tracks are known. Wanting it cached, the developer asks where the cache marker belongs: on the outer wrapper, inside the tool's description object, or in both places to be safe.

Pick one. With the Messages API beta header `inline-tools-2026-09-15`, a tool defined by value sits in a `tool_addition` block whose `tool_definition` object holds the `definition`. The prompt caching breakpoint, `cache_control`, may be set on that block or within the definition, never both. Wherever it is placed, it uses up part of the request's breakpoint limit. A deferred definition, one with `defer_loading: true`, can't have `cache_control`. These rules apply to supported models such as `claude-opus-5-6` on the Claude API, Claude Platform on AWS, Claude Models on Google Cloud (Anthropic managed) and Microsoft Foundry.